**What does /portco-financials-and-kpis-review do?**

It is a command included in the Carta Investors plugin on the Claude marketplace. Running it opens a financials extraction session for review and publishes it:

```
/portco-financials-and-kpis-review
```

The command is tied to a skill named carta-portco-financials-and-kpis. The plugin's listing describes the command as a "Deterministic entry into the carta-portco-financials-and-kpis skill's review route." In other words, the skill has a route for reviewing extracted financials, and this command is a fixed way into that route. Note that publishing the session is part of the command's description, alongside opening it for review.